**`This organization already has an active connection`, but no linked profile**

`This organization already has an active connection` opens the `error_description` of a `user_profile_already_linked` error in Claude Platform OAuth linked billing (beta). Sometimes the User profiles page shows none of that customer's profiles as **Linked**. In that case, the person might have selected a Claude organization belonging to another of the developer's customers. Send them to approve again, and ask them to check which organization they select.